**Q: In crm-autopilot's log-email example, I assume Claude finds the HubSpot deal by fuzzy-matching the email subject against deal names. Right?**

No, the match goes through the contact. In the happy-path example from the crm-autopilot skill in Anthropic's small-business plugin, Claude looks up the thread's external contact in HubSpot by email address and then finds the open deals associated to that contact.

With the sample data, `sarah.lin@acme.com` resolves to an existing contact, Sarah Lin of Acme Corp. She is associated to exactly one open deal, "Acme Q2 Expansion." Because only one open deal is tied to her, the match is unambiguous and no fuzzy match is needed. The thread subject, "Acme Q2 pricing follow-up," serves a different purpose in the example: it becomes the title of the logged activity.